Sometimes a Claude Messages API request is rejected for a field that the application's own code never wrote. A developer sets `status` on a tool result for an async call, yet the API complains that the block also has `is_error`. An SDK helper may have set that field while building the result. The remedy is to write the `tool_result` block by hand, without the helper, keeping `status` and leaving `is_error` out. The 400 message in this situation is `` `status` and `is_error` cannot be sent together ``, and a value of `false` triggers it too.